On the wire, thinking titles (beta status lines from the Claude Messages API) travel as server-sent events (SSE). Every title gets a separate `content_block_delta` event, where `delta.type` is `"thinking_delta"` and the `thinking` string finishes with a newline:

```sse
event: content_block_delta
data: {"type":"content_block_delta","index":0,"delta":{"type":"thinking_delta","thinking":"Outlining the provisioning and replication setup step.\n"}}
```

Not every `thinking_delta` holds a title. Those whose `thinking` string is empty should be skipped, and the interface should show whichever title came in last.